**Limit on held cross-session messages**

Held messages are incoming cross-session messages that Claude Code keeps back from Claude instead of delivering, for example because `crossSessionInbound` is set to `hold` or because the default rules require your approval. Claude Code holds at most 100 of them. Past that number, it drops the oldest.